Given an MCP server listening at `https://example/sse`, a Python program needs one request to make its tools callable by Claude. The program describes the server, references it by the same name in a toolset entry, and adds the beta flag:

```python
servers = [{"type": "url", "url": "https://example/sse", "name": "example-mcp"}]
toolsets = [{"type": "mcp_toolset", "mcp_server_name": "example-mcp"}]

client.beta.messages.create(
    model="claude-opus-5-6", max_tokens=1024,
    betas=["mcp-client-2025-11-20"],
    mcp_servers=servers,
    tools=toolsets,
    messages=[...],
)
```

Anthropic makes the connection server-side. The Messages API feature in use here is the MCP connector, which is in beta.